**Q: Honestly, I'm already fairly sure which technology I want. Is there any point listing the alternatives when I run the Engineering plugin's `/architecture` skill?**

Yes, list them anyway. One of the tips in the `/architecture` skill of Anthropic's Engineering plugin (anthropics/knowledge-work-plugins) is to name your options even when you are leaning one way. In the skill's words, "I'll give a more balanced analysis with explicit alternatives." If you favor Kafka for an event bus, for example, ask "Should we use Kafka or SQS for our event bus?" so that both candidates are named. The skill's Architecture Decision Record template has an Options Considered section in which each option is assessed in the same format.